An `AnthropicError` appears when the tool definitions sent by an Anthropic Python SDK tool runner change mid-run, unless the runner was created with `thread=False` (which sends the whole history with every request). Rewriting `tools` has other drawbacks: the prompt cache is missed, the runner gains no new function tool, and calls to tools added or taken out this way get "not found", though a tool given back as its definition keeps running. All of this follows from changing `tools` through `set_messages_params()`; `add_tools()` and `remove_tools()` (`inline-tools-2026-09-15` beta) are the methods to use.